Lena, a freelance web developer, finds a Claude Code plugin in someone's repository. All she has is the repository address, and she wants the shortest route to installing it.

Claude Code v2.1.337 or later installs a plugin straight from a git address in a terminal session. Lena types `/plugin install` herself, then types or pastes the address:

```text
/plugin install your-org/deploy-helper
```

Three address forms are accepted: a GitHub `owner/repo`, an `https://` clone URL that has no username in it, and a `git@` address.

No confirmation step comes before this install. For that reason, Lena should clone the repository and read the plugin's source before she runs the command.